"How Curative is building a national provider network with agents on Claude" is an Anthropic article dated November 10, 2026, written by Camy Pearson and Michael Segner. It belongs to the series "How startups build with Claude," which highlights how startups are transforming their industries with AI. The piece described how Curative, a health insurer, built a hierarchy of agents on Claude and used it to sign contracts with healthcare providers about 50 times faster than its team did in 2025. It lists Curative's stack as the Claude Platform, Claude Code and a bespoke claims system.